"Where do I put the model name?" asks an engineer at a ferry-ticketing company who wants a persistent coding helper for the fare engine and has only written plain Java services so far. The answer on Claude Platform is a Claude Managed Agents agent, the stored object that carries model, instructions and tools. In the Java SDK it is built with `AgentCreateParams` and sent through the beta client. The model ID string is wrapped in `BetaManagedAgentsModel.of(...)`:

```java
var agent = client.beta().agents().create(AgentCreateParams.builder()
    .name("Coding Assistant")
    .model(BetaManagedAgentsModel.of("claude-opus-5-6"))
    .system("You are a helpful coding assistant.")
    .addTool(BetaManagedAgentsAgentToolset20260401Params.builder()
        .addConfig(BetaManagedAgentsWebFetchToolConfigParams.builder().enabled(false).build())
        .addConfig(BetaManagedAgentsWebSearchToolConfigParams.builder().enabled(false).build())
        .build())
    .build());
```

`.name` labels the agent, `.system` holds its standing instructions, and `.addTool` attaches tools, here the agent toolset with both web tools off. The engineer saves `agent.id()` for later sessions and keeps this call out of the request path.